A volunteer coordinator uses Claude to search a membership database through a server he added by URL. Search is all he needs, but the server also offers a tool that deletes records. His workaround is to start every chat with "never delete anything."

Claude has a setting for this. His link is a custom connector to a remote MCP (Model Context Protocol) server, and individual tools on a connector can be blocked while the connector stays in place. To do it:

1. Go to the connectors list at claude.ai/customize/connectors/yours.
2. Select the connector.
3. Set the delete tool's permission to **Blocked**.

Blocking tools that aren't needed is a standard precaution for connectors added by URL, because those servers are unverified and their tools can create, modify, or delete data.